About a third of the cost per task in exchange for roughly 8 points of score: that is what Claude Opus 5.5 showed at `low` effort compared with `high` on Anthropic's SWE-bench Pro coding subset. A milder trade sits between the two. Giving up about 2.5 points brought the cost per task to about 70% of the `high` figure, and the setting that did so is `medium` effort, the default for Claude Opus 5.5.